`/goal` and a Stop hook in Claude Code both fire after every turn, but they differ in scope and setup. `/goal` is a session-scoped shortcut: you type a completion condition, and it is active for the current session only. A Stop hook is kept in your settings file and applies to every session in its scope. It can run a script when you want a deterministic check, or a prompt when you want a model to evaluate the result.